"Less prompt wrangling on complex tasks, more predictable results" is how one customer statement described Claude working with Notion. A second statement concerned files stored in Box, which users can transform into PowerPoint, Excel, and Word documents that follow their organization's standards. A third described Canva's plan to customize agents and go deeper into agentic workflows. All three appeared in Anthropic's announcement of Agent Skills, the folders of instructions, scripts, and resources that Claude loads for specific tasks.